The nonprofit where Kwame volunteers runs its site under more than one ending, including `example.org`. He would like one Claude Code rule that lets Claude fetch from them, but he worries that a star after the name would also admit a lookalike such as `example.evil.com`.

It wouldn't. In a WebFetch permission rule, which matches the hostname of the requested URL, a `*` in any position other than a leading `*.` or a bare `*` matches only the text between two dots. So Kwame can write:

```json
{
  "permissions": {
    "allow": ["WebFetch(domain:example.*)"]
  }
}
```

This matches `example.org`, where `*` stands for `org`. It doesn't match `example.evil.com`, because `*` would have to become `evil.com` and cross a dot. Wildcards in these rules require Claude Code v2.1.172 or later to match fetches.